**Q: Our Sentry org rejects the OAuth token in the Sentry triage Managed Agents quickstart. What are the options, and why can't an org-issued token go in the vault instead?**

The obstacle is the authorization header. When a Sentry organization rejects the user-bound MCP OAuth token, through SSO enforcement or a similar policy, the org-issued token that would work needs `Authorization: Sentry-Bearer`. The Managed Agents vault, which holds the quickstart's Sentry credential, can only send `Bearer`. For this case, the quickstart's `CLAUDE.md` in anthropics/claude-quickstarts tells Claude "Do not loop on re-authorizing." Claude is instead to show the user the "Known limitations" part of the README and the `sentry-cli` alternative it points to.